Every three months, a strategic account director sits down with a customer's vice president, and his draft slides are once again a list of which features got used. He wants a meeting that holds an executive's attention.

The partner-built Common Room plugin addresses this in the call-types guide of its call-prep skill, under QBR (Quarterly Business Review). The goal of a QBR there is to review progress, align on strategy and deepen the executive relationship.

Preparation starts with analyzing 90-day signal trends and the breadth of adoption across the customer's teams. For the presentation, the guide says to lead with business outcomes rather than feature usage, which means reordering his slides, and to surface 1-2 surprising stats. It also advises arriving with a forward-looking agenda and next-quarter goals, so the meeting covers what comes next along with what has happened.